Rather than read a certificate date by hand every Monday, a developer at a pet-food subscription service wants a pager alert when the refresh breaks. The connector between Claude and the warehouse server was installed with Helm and a setup token.

On Helm, the daily server certificate renewal for a Claude Enterprise MCP tunnel is run by a CronJob named `mcp-tunnel-cert-renew`. Its failed Jobs are what to alert on. The renewal signs a new certificate with the install's certificate authority (CA) once 30 days or less remain.

The alert fills a real gap, because the expiry warning on the tunnel's page in claude.ai never covers the server certificate. It doesn't watch the CA's expiry, since renewal doesn't check that date. An install with another install name uses that name in place of `mcp-tunnel`, and installs with your own server certificate need renewal by you.